A platform engineer adapting an agent demo wants to know whether the agent reliably holds off on backend code until its cloud infrastructure has been deployed. He finds the rule in the prompts but no evidence that it worked.

ONBOARDING.md in the riv2025-long-horizon-coding-agent-demo repository, which is now archived, warned that this CDK-first deployment flow was not yet validated. CDK is the AWS tool the project uses to define infrastructure. The prompt changes enforcing "wait for CDK deploy before writing handlers" were committed in `3744400`, but as of 2026-02-20 they had not been tested in a live run. The guide judged that the changes looked right, while cautioning that edge cases might remain.

Its advice was to monitor the next live run closely, looking in CloudWatch for polling activity against SSM, the AWS Parameter Store that the project uses for state coordination.